**Datarails FinanceOS connector: tool count and naming**

The Datarails FinanceOS connector for Claude lists 24 tools on its marketplace page. Every tool name begins with one of four prefixes: `get_`, `list_`, `profile_` or `start_`. An example of each is `get_currency_rates`, `list_data_models`, `profile_numeric_fields` and `start_aggregation_by_id`. The connector gives Claude read-only access to a company's consolidated financial data in Datarails.